**Which of five messages erases Claude's reasoning?**

Count the steps. First, a user asks "What's the weather in Paris?" Second, Claude thinks and calls a tool. Third, the app returns the tool's output as a `tool_result`. Fourth, Claude thinks again and answers. Fifth, the user types something new. Both thinking blocks disappear from the processed request at step five, not step three. The cause is stripping, set off by that closing text message. On the Claude API it is the default for Claude Haiku 4.5 and, where platforms still serve them, Claude Opus 4, Claude Opus 4.1, Claude Sonnet 4 and Claude Sonnet 4.5.